**The MCP deprecated features registry**

The deprecated features registry of the Model Context Protocol (MCP) lists the features that are currently Deprecated, meaning they are still part of the specification but scheduled for removal. Every Deprecated feature also documents a migration path. Where no migration is needed, the feature states that none is required instead.